Making changes on a connected data source is a separate ability from analyzing its data, and one Claude marketplace plugin claims both. Its listing extends analysis across Windsor.ai's 350+ sources but claims changes on only many of those sources, not every one. That plugin is Windsor.ai Ads and Marketing Data, which works through Windsor.ai in Claude, Cowork and Claude Code.